Picture a cleanup script that walks through a Claude Enterprise's groups with the Admin API, adding people to some, renaming others and deleting the unused ones. On certain groups each of those writes fails with status 400. One cause is ownership: when an identity provider provisioned the group, that provider owns it, and the Admin API will not alter its name, its members or its existence. The script can skip these groups by testing for `source_type: "scim"` before it writes.